The Rate Limits API on Claude Platform gives programmatic access to rate limits. It reads the current limits of both the organization and its workspaces, and it sets workspace rate limits. A workspace limit higher than the organization's is stored by the API as given, but the lower of the two values is the one enforced.